**HackerOne and Anthropic's security program**

HackerOne is the service through which Anthropic manages its security program. Security vulnerabilities are reported with a HackerOne submission form at this address:

https://hackerone.com/4f1f16ba-10d3-4d09-9ecc-c721aad90f24/embedded_submissions/new

The legal and compliance information for the Claude Science desktop app lists this form as its vulnerability reporting route. That app has closed, and Claude Science is now in Claude.